**When Claude Code pauses the retention sweep**

Claude Code can pause its retention sweep, the process that deletes local files older than the `cleanupPeriodDays` period. An administrator who collects OpenTelemetry events sees a pause as a `retention_sweep` event whose `result` is `"skipped"`. To learn why that machine paused, read `skip_reason` on the same event.